Someone who wants to capture a screen recording, a demo, a tutorial or a talking-head video and then share it can do so with Tella. The product has an entry in the Claude marketplace for its connector to Claude, and the phrase that entry uses for Tella is "the easiest way to record and share great-looking videos." The wording is the listing's own claim about the product.